"Where does this `wrkspc_` value go?" asks a new hire working on a radio station's Java playlist-blurb writer. The station's Claude API key isn't limited to a single workspace, and a colleague has sent over an id beginning with `wrkspc_` without explanation.

That value is a workspace id. In the Anthropic Java SDK it is sent in a header named `anthropic-workspace-id`, which is set when the API key is not scoped to one workspace. The header is attached while the client is being built, with `.putHeader(...)` on `AnthropicOkHttpClient.builder()`. The first argument is the header name and the second is the id:

```java
import com.anthropic.client.AnthropicClient;
import com.anthropic.client.okhttp.AnthropicOkHttpClient;

AnthropicClient client = AnthropicOkHttpClient.builder()
    .fromEnv()
    .putHeader("anthropic-workspace-id", "wrkspc_...")
    .build();
```

The `.fromEnv()` step still resolves the key from the environment, for example from `ANTHROPIC_API_KEY`.